The first half of a usage-review script at a drone-survey company on Claude Enterprise runs cleanly and prints organization events. The second half, which lists conversations using the same Claude Console credential, stops with HTTP 403:

```json
{
  "error": {
    "type": "permission_error",
    "message": "Missing required scopes. Got: ['api:admin', 'read:compliance_activities'] Needed one of: ['read:compliance_user_data', 'read:org_audit']"
  }
}
```

The credential is a Console Admin API key. Its `read:compliance_activities` scope explains why the Activity Feed, the Compliance API's event record, was readable. Content and directory endpoints require scopes that only a Compliance Access Key created in claude.ai can carry, so the Console key gets a 403 naming the scope that the endpoint family requires. To list chats, the developer asks the primary owner or an organization owner for a Compliance Access Key with `read:compliance_user_data`.